**Comparing three platforms for the Claude advisor tool**

Three platforms offer the advisor tool, and all three offer it in beta. The tool lets a faster, lower-cost executor model consult a higher-intelligence advisor model partway through generation. The platforms differ in which APIs carry it and in how many models they list.

| Platform | APIs (beta) | Messages API models | Mythos entries |
| --- | --- | --- | --- |
| Claude API | Messages API, Managed Agents | 19 | 5.2, 5.1, 5, Preview |
| Claude Platform on AWS | Messages API, Managed Agents | 15 | None |
| Claude Models on Google Cloud (Anthropic managed) | Messages API only | 18 | 5.2, 5.1, 5 |

**Reading the API column.** Claude Models on Google Cloud (Anthropic managed) is the one platform with no Managed Agents entry. An advisor there is a tool of type `advisor_20260301` in a Messages API request's `tools`. The Managed Agents form, an `advisor` setting in the agent's `multiagent` block, is listed for the other two platforms.

**Reading the model columns.** The Google Cloud total of 18 consists of three Fable, three Mythos, six Opus, four Sonnet and two Haiku models. Its three Mythos entries are Claude Mythos 5.2, Claude Mythos 5.1 and Claude Mythos 5. Claude Platform on AWS names no Mythos model for the advisor tool, which accounts for the gap between 18 and 15. The two cloud platforms therefore trade off: AWS lists Managed Agents without Mythos, and Google Cloud lists Mythos without Managed Agents.

**What the table leaves out.** HIPAA is not a column because the advisor tool has a single HIPAA status, "Not eligible". A `/v1/messages` request that includes the `advisor` tool is outside HIPAA eligibility.